Inversion at the item level occurs when a clearly weaker variant scores higher than a clearly stronger one on a particular eval case. Claude Platform's eval health checklist calls these inverted items and uses them as a smoke test, a fast way to detect trouble. A real inversion is possible, but a bug in the case or the grader is far more often the cause, which makes each inverted item a good place for close inspection.